**Q: Copied Anthropic's minimal Java example for Claude Managed Agents and noticed that the agent can't touch the web. Is that an oversight I should fix?**

It is deliberate. The minimal example disables both web tools, `web_fetch` and `web_search`, in the agent's toolset:

```java
.addConfig(BetaManagedAgentsWebFetchToolConfigParams.builder().enabled(false).build())
.addConfig(BetaManagedAgentsWebSearchToolConfigParams.builder().enabled(false).build())
```

Leave those lines alone unless the job, as it was described, needs the web. Only then should `enabled` be true on either tool. A general-purpose helper or an open-ended assignment does not meet that test, so both tools stay off in those cases. If you are building the agent for someone else, keep the web tools off and tell that person how to switch them on.